**400 error after my helper added `strict` to every tool**

My code stamps `strict` on each entry in `tools`, including the `wait_20261101` one for async tools. The Claude Messages API now rejects the request. Which optional properties can that tool take?

Exclude the wait tool from your helper. Among the optional properties that tools generally have, it accepts only `cache_control`, which works as on any tool. It takes none of the others, such as `strict`, `defer_loading`, `allowed_callers` and `eager_input_streaming`, and any one of them produces a 400 error. It also has an optional property of its own, `max_wait_seconds`. This entry is valid:

```json
{ "type": "wait_20261101", "name": "wait", "max_wait_seconds": 600 }
```

Check the model too: async tools need Claude Opus 4.8 or a newer model, and older ones return a 400 error for the wait tool.